**The browser use tool and where its browser lives**

Anthropic's browser use tool is identified as `browser_toolset_20260801`. It is a client toolset for API accounts, and its purpose is to let an agent both read and act in a web browser. That browser belongs to the developer's side of the system: the developer's application hosts it.

Hosting matters because of how the work is divided. Anthropic does not run the browser actions, so the browser stays in the developer's environment. A team that builds on `browser_toolset_20260801` therefore supplies the browser through its own application.

The toolset's working area is the viewport, meaning the part of the browser in which a page is displayed. Within the viewport of the hosted browser, the toolset reads four kinds of information:

1. The accessibility tree, the structured description of a page that browsers expose for assistive technology.
2. The elements on the page.
3. The forms.
4. The tabs.

These two points describe the tool from different sides. The list above sets out what an agent can read through `browser_toolset_20260801`. The hosting arrangement settles where that reading and acting take place, which is a browser in the developer's own environment, with Anthropic running none of the actions performed in it.